Client-side fallback is the pattern to use when an application calling Claude in Microsoft Foundry needs fallback behavior. It takes the place of server-side fallback, which is requested through the `fallbacks` parameter and which Foundry does not support. This gap applies to Foundry as a whole, so choosing Hosted on Anthropic instead of Hosted on Azure does not make `fallbacks` available.